The customer quote and the supplier RFQ (request for quotation) package are the two documents from the Claude for Manufacturing plugin that leave the plant. According to the plugin's `secret-config.md`, both have leaked, and neither leak was a rate. One customer quote contained a note explaining which margin rule had been applied and that a different rule existed for a named other customer. One supplier package, going to the incumbent supplier's competitors, held the incumbent's unit price and PO number.